A grocery wholesaler's lookup bot sorts Claude projects with a line like `id.startswith("chan_")`, and it keeps a separate code path for fetching each group. A teammate asks whether that string check is safe to build on.

The pattern is real. In the Claude Compliance API for Claude Enterprise, a classic project's ID starts with `claude_proj_`, and a project in the new projects experience (one ongoing conversation coordinated by Claude) has an ID starting with `chan_`. Project IDs should still be treated as opaque strings. The kind of project is read from the `is_coordinated` field, which is `true` for the new experience and `false` for classic.

Separate fetch paths are unnecessary too. Every chat, file and project endpoint that reads a project by ID accepts both forms, so the bot can pass along whichever ID it received.